**Claude availability in the Caribbean**

Claude can be accessed in twelve Caribbean countries: Antigua and Barbuda, the Bahamas, Barbados, Dominica, the Dominican Republic, Grenada, Haiti, Jamaica, Saint Kitts and Nevis, Saint Lucia, Saint Vincent and the Grenadines, and Trinidad and Tobago. All twelve are entries on the list of supported locations that Anthropic publishes in the Claude Help Center.